**After I start a Claude Managed Agents session, is it output-only, like tailing a log? Or can my app keep talking to it?**

Your app can keep talking to it. Traffic with a session in Managed Agents, which is in beta, runs in both directions:

- **Outbound, from the session to you:** the session streams events back to your application.
- **Inbound, from you to the session:** your application sends user messages and tool results.

A session is one run of a persisted agent config, started with `POST /v1/sessions`. Plan your integration with two parts: one that consumes the event stream, and one that sends input. A chat front end, for example, would read events to show progress and forward what the user types next as a user message.